**Knowing when to stop reading one agent's stream**

A sailing-route planner shows skippers the live progress of the helper agent that studies tide tables. Lacking a better signal, the developer closes the feed after thirty seconds of silence, which sometimes cuts the helper off in the middle of its work.

Claude Managed Agents (beta) provides the signal. Each subagent runs in its own thread, and a loop draining that thread's stream should break on `session.thread_status_idle`. In Python:

```python
stream = client.beta.sessions.threads.events.stream(thread_id, session_id=session_id)
for event in stream:
    if event.type == "session.thread_status_idle":
        stop_reason = event.stop_reason
        break
```

Leaving the loop is half the job. The event's `stop_reason` has the same shape as the one on the session-level `session.status_idle` and deserves the same check. An idle thread may be awaiting input, or it may be paused at the session's shared budget with `budget_reached`, in which case the tide analysis may be unfinished.